# Troubleshooting: a streamed Claude reply is cut short, but no error was raised

**Applies to:** the Claude Platform Messages API with the Anthropic Python SDK.

**Symptom.** The loop over `stream.text_stream` ends normally, yet the reply on screen is unfinished.

**Explanation.** A stream can end without an error and still leave the reply incomplete. Even the final event, `message_stop`, tells you only that you have everything Claude sent. A reply that ran into the `max_tokens` limit ends with `message_stop` too.

**Diagnosis.** After the loop, call `stream.get_final_message()` and read `stop_reason`. The `...` below stands for the `model`, `max_tokens` and `messages` arguments.

```python
import anthropic

client = anthropic.Anthropic()

with client.messages.stream(...) as stream:
    for text in stream.text_stream:
        print(text, end="", flush=True)
    stop_reason = stream.get_final_message().stop_reason
```

Four values matter most:

| `stop_reason` | Meaning | What it means for the app |
|---|---|---|
| `end_turn` | Claude finished the reply. | The text is complete. |
| `max_tokens` | The reply reached the length limit. | The text is incomplete. |
| `refusal` | Claude declined to respond. | Discard the text and clear it from the screen. |
| `None` | The stream ended early. | Handle it as an interruption. |

**If the value is `max_tokens`.** Look at the number in the request, because the `max_tokens` parameter caps how long a reply can be. On Claude Opus 5.5 (`claude-opus-5-5`), the same number also covers any thinking Claude does before answering. Set it high enough to hold both the thinking and the reply.